**I'm new to this admin role. What tooling do I need to set up our EDR sensor in the Claude Cowork VM, and where do the install files come from?**

You need device management. For Macs, that means a mobile device management (MDM) tool. For Windows, it means some way to set registry policy, and Group Policy or Intune are examples. The files and instructions come from your endpoint detection and response (EDR) vendor, and each vendor supplies its own, so follow that vendor's setup guidance. Running a sensor in Cowork's local virtual machine (VM) is in beta for Team and Enterprise plans and needs Claude Desktop 4.4212.0 or later (the .msix build on Windows).